`@anthropic-ai/sdk` ties the Claude API version to its own major version. Every Claude API request uses an API version, and the Anthropic TypeScript SDK applies the one that was current when its major version was released. A project therefore adopts a new API version by upgrading to a new major version of the package. SDK version 1.0.0 shows the pairing concretely, as it was the first release to use API version `2026-10-21`.